A hand-written Claude Desktop on 3P configuration has to state which provider it uses and how it authenticates. Claude Platform on AWS is identified by the value `anthropicAws` in `inferenceProvider`. AWS sign-in is written as `interactive`, an AWS profile as `vendor-profile`, an API key as `static`, and a helper script as `helper-script`, each as the value of `inferenceCredentialKind`. With AWS sign-in or an AWS profile you list the models yourself, so those two methods need one more key, `inferenceModels`.